**Pitfalls that play out over the long term**

Some risks of AI use in creative practice are immediate, and others belong to the long run. Claude Academy's AI Fluency for Creative Work course sorts the common pitfalls along that line while teaching learners when to delegate and when not to. It puts two in the long-term group and names them convergence and skill atrophy.